**The `supersedes` field on `SDKAssistantMessage`**

`supersedes` is an optional field, typed `UUID[]`, on the TypeScript Agent SDK's assistant response message, `SDKAssistantMessage`. It lists the UUIDs of earlier messages that the current message replaces. An application that displays the conversation should remove those earlier messages as soon as the message carrying the list arrives.

```typescript
// displayed is your own Map of shown messages, keyed by uuid
if (message.type === "assistant") {
  for (const id of message.supersedes ?? []) displayed.delete(id);
  displayed.set(message.uuid, message);
}
```